**Q: I build Claude Code extensions and have two needs. Can a pre-tool hook pass extra information to the model, and can a skill find out which session it's running in?**

Both were added in Claude Code 2.1.9. For the first, that release added support for `PreToolUse` hooks to return `additionalContext` to the model. For the second, it added a string substitution that lets skills access the current session ID:

```
${CLAUDE_SESSION_ID}
```

The two features apply to different extension types: `additionalContext` is something a `PreToolUse` hook returns, and `${CLAUDE_SESSION_ID}` is a substitution used in skills.